**Forward proxy setup comes first**

A forward proxy on the network must be set up before the Claude Enterprise MCP tunnel install begins. Two cases skip the step: it was already done for this install, or the engineer is adding a host, a procedure that copies the first host's files. Images built for the forward proxy are tied to a release, so any built on a release other than the one being verified need to be built again on the verified one.